**List Invites, Get Invite and Delete Invite (Claude API)**

List Invites, Get Invite and Delete Invite are three beta Organization endpoints in the Claude API that work with invites, meaning invitations for users to join the organization.

```
GET    /v1/organizations/invites
GET    /v1/organizations/invites/{invite_id}
DELETE /v1/organizations/invites/{invite_id}
```

List Invites lists the organization's invites. Get Invite retrieves a single invite by its ID. Delete Invite deletes an invite that is pending.